Readers keep finding Amara's older hiking articles through search, and her trail videos still draw viewers, but almost nobody subscribes afterward. She wants that steady audience to become newsletter readers.

In the Email List Growth - Automations.app plugin, listed in the Claude marketplace, the skill that fits is `content-upgrades-and-newsletter-growth`. The listing describes it as growing an email list from search traffic, blog posts, YouTube descriptions, resource hubs and evergreen content, meaning material that stays useful over time.

The skill works with two things: relevant content upgrades and signup placements. A content upgrade is an extra tied to the piece someone is reading or watching, and a signup placement is the spot where the invitation to subscribe appears. Amara's articles and her YouTube descriptions are both among the channels named. Selecting "Add to Claude" on the listing installs the plugin with this skill.